**Applying one restriction to every member in group-based mode**

To deny `Bash(curl *)` for all Claude Code users in an Enterprise organization that uses per-group server-managed settings, placing the rule in the organization-wide configuration alone isn't enough. The rule has to be repeated in each group's configuration and in the catch-all that covers unmatched members. The reason is that group configurations merge neither with one another nor with the organization-wide one, so a setting left out of a group's configuration doesn't reach that group from elsewhere in server-managed settings. Organizations with HIPAA enabled don't have group configurations yet.